The pitch that won Amara's first customers fell flat when she gave it to an analyst, and she has never run marketing or sales programs. Anthropic's Founder's Playbook for AI-native startups says Claude can help build foundational go-to-market (GTM) resources from scratch. It lists market segmentation, messaging architecture, analyst relations strategy, sales playbooks, and investor-facing metrics narratives. The playbook explains why a single pitch is not enough: public investors, enterprise buyers and Wall Street analysts each have their own vocabulary and evaluate a company against their own standards. Claude's role, as the playbook describes it, is to translate the product's value propositions into a product marketing approach relevant to each audience segment. Amara can work with Claude on separate messaging for each group that she needs to reach.